**A repository's hooks ran without any trust prompt**

Hooks from a repository's settings files can execute in a folder the user has never approved, with no dialog appearing first. Claude Code does this whenever it regards the folder as trusted by default, which covers four cases: runs started with `-p`, runs started with `--init-only`, SDK sessions, and sessions with piped or redirected stdout. All four count as non-interactive sessions, where the workspace trust dialog is skipped.